Claude Models on Google Cloud (Anthropic managed), Claude Models on Google Cloud (Google managed) and Microsoft Foundry (hosted on Anthropic) agree on which models take effort, the token-spending parameter, in the Messages API. All three list the same 18: Claude Fable 5.2, 5.1 and 5; Claude Mythos 5.2, 5.1 and 5; Claude Opus 5.6, 5.5, 5, 4.8, 4.7, 4.6 and 4.5; Claude Sonnet 5.6, 5.5, 5 and 4.6; and Claude Haiku 5.5.